Priya maintains a small web shop and is tired of scanners that bury her in warnings about things like a missing request cap on an endpoint. Before adding another tool, she asks which kinds of reports it will hold back.

The Claude Code Security Reviewer, a GitHub Action from the repository anthropics/claude-code-security-review, uses Claude to check pull requests for vulnerabilities. It automatically excludes a variety of findings that are low in impact or prone to being false positives, meaning reports of problems that are not real. The purpose is to keep attention on high-impact vulnerabilities. The categories it drops include:

- Denial of Service vulnerabilities
- Rate limiting concerns
- Memory/CPU exhaustion issues
- Generic input validation without proven impact
- Open redirect vulnerabilities

Priya's missing request cap is a rate limiting concern, so by default it falls in an excluded category.